Nadia teaches a course on agent integration and is preparing a lab in which students attach something to a session, inspect it, change it and remove it. She needs the exact routes.

The Claude Managed Agents beta Sessions API manages session resources with five endpoints on two paths:

```
POST   /v1/sessions/{session_id}/resources                 Add
GET    /v1/sessions/{session_id}/resources                 List
GET    /v1/sessions/{session_id}/resources/{resource_id}   Get
POST   /v1/sessions/{session_id}/resources/{resource_id}   Update
DELETE /v1/sessions/{session_id}/resources/{resource_id}   Delete
```

The collection path, ending in `/resources`, adds a resource with `POST` and lists them with `GET`. The path that ends in `{resource_id}` addresses one resource. Nadia points out to her students that `POST` does two jobs: it adds a resource on the collection path and updates an existing one on the single-resource path.